**Length limits when declaring an MCP server**

An endpoint of up to 2,048 characters and a label of 1–255 characters are what Claude Managed Agents (beta) allows for a remote Model Context Protocol (MCP) server. The endpoint goes in `url`. The label goes in `name` and must be unique within the agent. A third required field, `type`, accepts only `"url"`:

```json
{"type": "url", "name": "github", "url": "https://api.githubcopilot.com/mcp/"}
```

Objects like this are listed at agent creation in `mcp_servers` (`MCPServers` in Go, `McpServers` in C#, `mcpServers` in Java and PHP). On Amazon Bedrock, server URLs give way to AgentCore Gateways.